Every week, Hamid's reporting service at a regional bus company asks Claude to turn ridership figures into a summary in the house format. The step-by-step procedure is pasted into four separate scripts, and whenever the format changes he has to hunt down each copy.

Skills on the Claude Platform address this repetition. A Skill packages a procedure once so that it can be reused across API calls. Hamid would put the summary procedure into one Skill and reuse it in the calls that his scripts make, in place of four pasted copies.

A Skill suits him because the thing he repeats is a way of doing a job. For connecting Claude to third-party tools, the Claude Platform offers MCP servers. The Claude Academy course Claude Platform 101 teaches both as ways to extend an agent beyond the developer's own code.